Interleaved thinking affects caching because it puts more thinking blocks between tool results. Without it, Claude thinks once at the start of its turn; with it, Claude can think again after each result. Dropping or clearing one of these thinking blocks invalidates more of the cache as a consequence. In a Messages API tool loop, each response goes back whole, with its thinking blocks, when the next tool result is returned.